**Q: About to write a big switch statement over Claude's mouse and keyboard calls. Is there anything in the official SDKs that I should look at before I do?**

If you work in Python or TypeScript, yes. Both SDKs offer a computer toolset class, currently in beta, that parses each action Claude requests and builds the result for it, and it is the place to start for computer use in those two languages. The beta label applies to the SDK class; the computer toolset itself, `computer_toolset_20260801`, is generally available and needs no beta header. Computer use remains a client-side tool, so your application still provides the sandboxed desktop and executes the actions. The class is documented at `https://platform.claude.com/docs/en/agents-and-tools/tool-use/browser-use-sdk.md`.